**I'm new to this. Once Zoom's Video SDK UI Toolkit is imported on my web page, how do I actually get someone into a video session and back out again?**

Call `uitoolkit.joinSession(sessionContainer, config)`. The first argument is a DOM element such as a div. The config holds `videoSDKJWT`, `sessionName`, `userName`, `sessionPasscode` and `featuresOptions`, which switches components on or off. To end the session, pass the container to `uitoolkit.closeSession`.

```html
<div id="sessionContainer"></div>
```

```javascript
const config = {
  videoSDKJWT: "your-jwt-token",
  sessionName: "SessionA",
  userName: "UserA",
  sessionPasscode: "abc123",
  featuresOptions: { video: true, audio: true, leave: true },
};

const sessionContainer = document.getElementById("sessionContainer");
uitoolkit.joinSession(sessionContainer, config);

// When finished
uitoolkit.closeSession(sessionContainer);
```